`thinking.type` is the Messages API field that turns off thinking, Claude's reasoning before an answer. Two values do this: `"disabled"` and `"between_tools"`. Each Claude model accepts one of them or neither, so the value has to match the model. With either value set, the `thinking` object takes no other field. In the Python SDK, the argument for Claude Haiku 5.5 looks like this:

```python
thinking={"type": "disabled"}
```